**Am I right that with MYOB I'll still have to dig out a bank statement to close the month with Claude?**

You're right. In the month-end-prep skill of Anthropic's small-business plugin, MYOB supplies the profit and loss statement (P&L) and the AR/AP balances, meaning accounts receivable and accounts payable. It doesn't supply bank balances. The bank side of the close therefore has to come from a bank statement, even when MYOB is connected, so have the statement for the target month ready before you start. If MYOB isn't connected at all, Claude also asks for the month's P&L and transaction detail as two exports. The skill's MYOB mapping is in `reference/v2_sources.md`.